**Q: After Claude answers an API request, what happens to all the analysis it did on my prompt? I assumed it hangs on to it for my next call.**

Without prompt caching, it doesn't. Once Claude sends the response, it discards the preprocessing it did on your input: the tokenization (splitting the prompt into smaller pieces), the embeddings created for each token, and the context analysis based on surrounding text. All of it is gone when the next request comes in, even if that request contains identical text. Keeping the work around is what the Claude API's prompt caching feature adds: it stores those results in a cache so that a later request with the same content can reuse them.